**Authenticated access without handing over credentials**

Claude Code and Agent SDK agents often need to call APIs, access repositories or interact with cloud services, and the challenge is allowing that while keeping the credentials unexposed. The recommended answer is to have the agent send credential-free requests to a service located outside its security boundary. That service attaches the credentials and sends the request onward to its destination. This arrangement is called the proxy pattern.